The Microsoft Learn MCP Server is the server described on the Microsoft Learn plugin page in the Claude marketplace. According to that listing, it enables clients to bring in trusted and up-to-date information directly from Microsoft's official documentation. The listing names GitHub Copilot as one such client and extends the description to other AI agents as well.